# Troubleshooting: an MCP client aborts authorization after an issuer check

**Symptom.** A Model Context Protocol (MCP) client receives an authorization response, refuses it and stops the flow.

**Background.** MCP proposal SEP-2468 (created 2026-03-25, Final) follows RFC 9207 to counter authorization mix-up attacks. It recommends that responses carry an explicit issuer parameter, `iss`, and requires clients to validate it, so a client working with several identity providers can reject a response from an unexpected issuer. The proposal is a historical record, and the current MCP specification is authoritative.

**Cause 1: the values differ.** The client works out the expected issuer for its request and compares it with the received `iss`. Anything short of an exact match MUST be rejected, with the response treated as invalid and the flow aborted. The client is behaving correctly; investigate why the response names another issuer.

**Cause 2: the host drops `iss`.** When the server advertises `authorization_response_iss_parameter_supported: true` but the host's callback handling does not pass `iss` to the SDK, flows are rejected. Extract `iss` from the redirect URI alongside `code`.

**Cause 3: the client discards an unadvertised `iss`.** Authorization servers SHOULD include `iss` in responses, error responses included, and those that do MUST set `authorization_response_iss_parameter_supported: true` in their metadata. If the flag is missing, the server operator should add it. The client needs a fix too: RFC 9207 §2.4 says clients SHOULD discard such responses but leaves the decision to local policy, and SEP-2468 has MCP clients compare the value instead. A matching `iss` is accepted without the flag, while a mismatch is rejected whether or not the flag is set.